Before citing an appellate opinion in a brief, a paralegal wanted more than a snippet. She needed the whole opinion, and she wanted to see how other cases related to it by citation. With Paxton Legal Research connected in Claude, she had three ways to dig in. She could open the source links attached to results. She could retrieve the full source text instead of an excerpt. And she could inspect case citation relationships along with whatever status information was available for the case. Paxton describes that status information as "available," so it may not exist for every case. Paxton also cautions that citation relationships do not establish that an authority is controlling or current, so she passed the opinion and its citation picture to the supervising attorney for review.